CLAUDE.md, the project context file for Claude Code, is maintained under two guidelines in Anthropic's AI-native SDLC playbook. The first is a working rule for additions: "When Claude makes a mistake twice, the correction goes into CLAUDE.md." The second is a size limit of under a page. The playbook's reason is that Claude reads all of the file at the start of a session, so anything stale takes up context for no benefit. Its example file records such corrections this way:

```markdown
## Things Claude gets wrong
- Do not bump dependency versions; the platform team owns them.
- The legacy v1/ package is frozen; changes go in v2/.
```